**A read-only MCP tool can't do harm, can it?**

*The vendor's MCP server only returns text, so I figured declaring all its tools on my self-hosted agent is harmless.*

Text is enough to matter. In Claude Managed Agents (beta), a wrapped tool's name, description and results enter the model's context as untrusted input, and they can influence what the agent does with its other tools, including `bash` on the worker host. Wrap only MCP servers you operate or trust, and declare only the tools you intend the agent to use. In Python, filter the server's listing before declaring:

```python
WANTED = {"get_order_status"}
listed = await mcp_session.list_tools()
chosen = [tool for tool in listed.tools if tool.name in WANTED]
```

Custom tools also default to `always_allow`, so add a `permission_policy` to each.